**The `thinking` field on Claude Platform**

The `thinking` field is the setting that configures thinking in the Claude API. Its values do not carry one fixed meaning across Claude Platform, because what a value does depends on the model that handles it. A developer who sets `thinking` therefore needs two pieces of information: the value being supplied and the Claude model that will receive it.